Noah trimmed the text in his Claude Code bottom bar to exactly 76 characters for an 80-column terminal, yet the end still got clipped with `…`. The line starts with a folder icon, 📁, which he had counted as one character.

For the Claude Code status line, the bar that shows a configured script's output, width is measured in terminal columns, and an emoji such as 📁 counts as two. His 76-character line therefore takes 77 columns, one over the limit. That limit is the terminal width minus four columns, which leaves room for the spacing Claude Code adds on each side:

```bash
max_width=$((COLUMNS - 4))
```

Claude Code supplies the width in `COLUMNS`. Noah counts each such emoji as two columns when he compares his line against `max_width`, and subtracts twice the `padding` value too if he has set one.